While reviewing a draft protocol, a regulatory affairs specialist notices that a quality-of-life score is labeled as a secondary measure, yet the statisticians left it out of their alpha conserving plan. The product team assumes the label alone settles its status.

It does not, according to the NIH/FDA clinical protocol template in the clinical-trial-protocol skill of the anthropics/healthcare repository. Directly below the Objectives and Endpoints table, the template states: "Endpoints that are not listed in an alpha conserving plan will be considered exploratory." An endpoint is a specific measurement or observation used to assess the intervention's effect. The template also says primary and secondary endpoints should be adjusted for multiplicity, and that if a claim is sought for secondary endpoints, the statistical plan for that adjustment should align with those objectives.

She tells the team to list the score in the alpha conserving plan or accept that it will be considered exploratory.